An operator at a ferry-timetable app assumes that turning on a hostname allowlist simply adds a filter on top of the existing address blocks. The two setups actually work in opposite directions.

The `cma-sandboxes` Helm chart for Claude Managed Agents (beta) runs a sandbox per session on Kubernetes and has two modes for egress, meaning outbound traffic. The default opens the public IPv4 internet and blocks private address ranges, the cloud metadata server, and the addresses in `egress.clusterCIDRs`. The other mode, chosen by setting `egress.mode` to `fqdnGke` on GKE with Dataplane V2, limits connections to port 443 on the hosts in `egress.fqdnGke.hosts`.

In `fqdnGke` mode there is no list of blocked ranges. Whatever address a listed name resolves to is allowed, so the operator should list only hosts whose DNS they trust.